**Q: What is Enginy in the Claude marketplace? A colleague mentioned it and I can't tell what it's for.**

Enginy is a plugin listed in the Claude marketplace at claude.com/marketplace/plugins/enginy, and it is aimed at business-to-business (B2B) sales outreach. Its listing describes three main jobs. It finds B2B prospects by hiring signals, it enriches contacts, and it previews personalized campaigns. A prospect here means a person or company you might want to sell to. These are the listing's own claims about the plugin. The package includes a connector named Enginy and a set of skills for building lead lists, writing messages, researching accounts and analyzing campaign results.